**Editing a user profile with AWS credentials**

Someone holding an AWS access key pair, a session token and a workspace ID can change a user profile by having curl sign the call. The `--aws-sigv4` option takes `aws:amz:$AWS_REGION:aws-external-anthropic`, `--user` takes the key pair, and the token and workspace ID travel as headers. This is how Claude Platform on AWS is called for the beta Update User Profile operation, shown here renaming a profile.

```bash
curl https://aws-external-anthropic.$AWS_REGION.api.aws/v1/user_profiles/$USER_PROFILE_ID \
    --aws-sigv4 "aws:amz:$AWS_REGION:aws-external-anthropic" \
    --user "$AWS_ACCESS_KEY_ID:$AWS_SECRET_ACCESS_KEY" \
    -H "x-amz-security-token: $AWS_SESSION_TOKEN" \
    -H "anthropic-workspace-id: $ANTHROPIC_AWS_WORKSPACE_ID" \
    -H 'anthropic-version: 2026-10-21' \
    -H 'Content-Type: application/json' \
    -d '{"name": "Example User"}'
```